**Max upload size for the Claude Files API? And is there an overall cap?**

There are two storage limits. A single file can be up to 500 MB, and total storage is 1 TB for each organization. The second figure is counted at the organization level, even though access to files is scoped by workspace.

As an example, a 300 MB dataset fits within the per-file maximum, while a 700 MB file exceeds it. If the 1 TB total is your concern, expiration helps: when a file uploaded with the `expires_in_seconds` form field reaches its `expires_at` time, its content is released from your storage quota.